A game developer uses a copyleft audio library and asks whether it matters that he could either compile it into the executable or load it separately at runtime. According to the `oss-review` skill in the ip-legal plugin of Anthropic's claude-for-legal repository, this linking relationship determines whether copyleft actually triggers.

Static linking or compiling together combines the works into one binary, a strong signal that copyleft triggers. Dynamic linking to a shared library keeps the works separable at runtime; LGPL explicitly permits this as a "work that uses the Library," while GPL's position is contested, with the Free Software Foundation (FSF) saying derivative and others disagreeing. Header inclusion or inline functions can create a derivative work depending on how much is included. Subprocess or inter-process communication (IPC), where separate processes talk over well-defined interfaces, is generally not derivative.